Support engineers at a retail company ask Claude questions in a Slack channel, and every so often the work finishes but no reply appears. Fatima, who builds the slim container image behind those sessions, gets the ticket.

The channel uses Claude Tag, routed to a Claude Code self-hosted environment (public beta on Team and Enterprise plans), where runners inside the company network execute the sessions. The reminder to post the reply is a hook that the control plane supplies, and two things in the image decide whether it can run:

```bash
claude --version
python3 --version
```

The runner must be Claude Code v2.1.229 or later, because older runners ignore supplied hooks. The second command must succeed inside the runner image, because the hooks run `python3`. If both pass, Fatima's next check is that no settings file turns hooks off.